A fintech startup's release job gets a server error while uploading its reconciliation plugin, and the on-call engineer cannot tell whether the build landed. The job kept no record of the plugin's earlier state.

With the Claude Enterprise Plugins API, record the plugin's `latest_version_id` before each call to `POST /v1/organizations/plugins/{plugin_id}/versions`. That value is needed to find out whether a failed upload was stored. In the Anthropic Python SDK:

```python
client = anthropic.Anthropic()

plugin = client.organization.plugins.retrieve("plugin_01Hq3vX8kZcN2mB7pR4tY9wL")
latest_before_upload = plugin.latest_version_id
```

Server errors from the upload differ in what they establish. A `503 registration_pending` means that the version was stored but its registration did not complete. After any other `5xx`, the version might have been stored, so the job cannot treat the error as proof that nothing was saved. Reading the plugin requires the `read:plugins` scope.